**Installing the Anthropic SDK for PHP and Rust**

*I assumed PHP and Rust developers had to hand-write HTTP calls to use Claude Managed Agents. Is that still the only way?*

No, Anthropic has an SDK for both languages, and each is installed alongside a companion package. In PHP, Composer installs the SDK together with Guzzle version 7 in one command:

```bash
composer require "anthropic-ai/sdk" "guzzlehttp/guzzle:^7"
```

Rust takes two Cargo commands, one for the `anthropic` crate and one for Tokio with the `macros` and `rt-multi-thread` features turned on:

```bash
cargo add anthropic
cargo add tokio --features macros,rt-multi-thread
```

Note the different package names: Composer knows the SDK as `anthropic-ai/sdk`, while Cargo calls it `anthropic`. Managed Agents itself is a beta feature.